**Shape of a `@tool` handler (Claude Agent SDK, Python)**

A `@tool` handler is the function that runs when the agent calls a custom tool in the Claude Agent SDK. In Python it is async, it receives a single `args` dict, and it returns `{"content": [{"type": "text", "text": ...}]}`. This handler reads two keys from `args` and serializes its result as JSON text:

```python
import json
from claude_agent_sdk import tool

@tool("check_policy", "Look up the expense policy for a category...", {"category": str, "amount": float})
async def check_policy_claude(args):
    limits = {"meals": 75.0, "travel": 500.0, "software": 200.0, "other": 50.0}
    category, amount = args["category"], args["amount"]
    result = {
        "category": category,
        "limit": limits.get(category.lower(), 50.0),
        "requires_receipt": amount > 25.0,
    }
    return {"content": [{"type": "text", "text": json.dumps(result)}]}
```